An owner reading product rankings needs to know how much of the business those rankings represent. For that reason, skills in Anthropic's Small Business plugin add up a QuickBooks product breakdown and set the sum against income for the matching period before drawing anything from it. Where the sum falls materially short of the profit-and-loss figure, the covered share has to be stated ahead of the first conclusion. This rule is Trap 5 in the plugin's `quickbooks-report-traps.md` file.